**`access_control.allow_cidrs` and gateway warnings**

`access_control.allow_cidrs` is a gateway setting that Claude Code 2.1.268, released September 10, 2026, began checking at startup. When the setting was empty, the gateway issued a startup warning. The same release added a second, separate warning that appeared only once: the first time a request arrived from a public address. The two warnings therefore had different triggers, one tied to configuration at launch and the other to incoming traffic.